**First time touching this API. What's the smallest Python snippet that proves my Enterprise Admin key works for plugins, and do I need to write a paging loop?**

List your plugins with the Anthropic Python SDK. The example reads the Enterprise Admin API key from the `ANTHROPIC_API_KEY` environment variable, and the key needs a read scope such as `read:plugins`.

```python
client = anthropic.Anthropic()

plugins = client.organization.plugins.list(owner_type="organization", limit=20)

for plugin in plugins:
    print(f"{plugin.id}: {plugin.name}")
```

`owner_type="organization"` selects plugins in your organization's own marketplaces, and they arrive newest first. No paging code is required, because iterating over the result fetches further pages automatically. `limit=20` sets the page size rather than the total. The Plugins API works for Claude Enterprise organizations only.